A year ago, an engineer at a logistics firm wrapped Claude in workarounds for things it handled poorly. Her manager now asks why she wants time to re-examine code that still runs.

She can point to Anthropic's April 2026 article on agent harness design. It cited Anthropic co-founder Chris Olah, who says that generative AI systems like Claude are grown more than they are built. Researchers set the conditions to direct growth, but the exact structure or capabilities that emerge aren't always predictable.

The article drew a consequence for the agent harness, meaning the loop, tools, context management and guardrails around a model. A harness encodes assumptions about what Claude can't do on its own, and those assumptions grow stale as Claude gets more capable. Anthropic argued that they should be tested. Each of her workarounds is one such assumption, and the review checks which still hold.